**From an event ID and a line of text to a custom tool result in Go**

Answering a custom tool call in Claude Managed Agents with text takes two inputs: the ID of the `agent.custom_tool_use` event, such as `sevt_abc123`, and the text itself. Skip the whole step when `evaluated_permission` is `deny`, and confirm an `ask` before the tool is run. Otherwise the Anthropic Go SDK (beta) puts the ID in `CustomToolUseID` and the text under `OfText` in `Content`, both fields of `anthropic.BetaManagedAgentsUserCustomToolResultEventParams`.

```go
toolUseID := "sevt_abc123"
output := "All 42 tests passed."

result := &anthropic.BetaManagedAgentsUserCustomToolResultEventParams{
    CustomToolUseID: toolUseID,
    Content: []anthropic.BetaManagedAgentsUserCustomToolResultEventParamsContentUnion{{
        OfText: &anthropic.BetaManagedAgentsTextBlockParam{Text: output},
    }},
}
```